**The 60-day window for a new chart-created environment key**

No timer or background process refreshes the environment key that the self-hosted Claude Managed Agents Helm charts created on Kubernetes. A replacement is written to the key's Secret only when two things coincide: the existing key is within 60 days of expiring, and an operator upgrades the server's Helm release. The one mechanism that renews this key is `helm upgrade` of the `cma-server` chart:

```bash
helm upgrade cma-server kubernetes/server/chart --namespace cma-server -f cma-server-values.yaml --wait
```